A team lead is writing onboarding notes and wants to say what happens if Claude tries to delete something like the home directory or the project folder itself. Her developers switch between two modes at their desks, and the locked-down scripts use a third.

Claude Code calls such a command a critical-path removal, with `rm -rf ~` as a typical case. The default outcome follows the permission mode:

| Mode | Default outcome |
| :- | :- |
| `default` (Manual) | Asks for approval |
| `acceptEdits` | Asks for approval |
| `dontAsk` | Denies it |

So `acceptEdits`, which runs file edits and common filesystem commands without asking, still stops for this kind of removal. The scripts in `dontAsk` mode get a denial and no question. Her notes should add that an ask rule or a `PermissionRequest` hook can change these defaults in some modes.